Applying from a vendor's link in Anthropic's Verification Portal is done once for the whole company. This route is for a company that uses Claude inside a software vendor's product and was asked by that vendor to apply for zero data retention or Enterprise Frontier Safeguards (EFS, in beta). A company with more than one Claude organization picks the organization that applies, and it makes that choice before it opens the link.